An auction house's audit log records a member's fields before and after each admin action. Its developer is adding a forced logout for Claude Enterprise (claude.ai) staff in Python and expects some status field to flip in the reply.

No field does. The Admin API's beta sign-out returns 200 with the member's `user` object, and the role and other fields are unchanged. The log should record the action itself instead of a difference. The method sits under `client.beta` and takes the `id` that the member list returns:

```python
import anthropic

client = anthropic.Anthropic()

user = client.beta.organization.users.sign_out("user_01AbCdEfGhIjKlMnOpQrSt")
print(f"id: {user.id}")
```

The key needs the `write:members` scope, and the SDK sends the required header `anthropic-beta: admin-user-sign-out-2026-10-08`. The sign-out covers the person's whole Claude account on every browser and device, and they can sign in again right away.